**Errors from the Retrieve Message Batch results endpoint**

A Message Batch is a set of requests handled through the Claude API's Message Batches API. Its output is fetched with `GET /v1/messages/batches/{message_batch_id}/results`, which streams a `.jsonl` file holding one JSON object per request. The call that fetches this file can itself fail, and its failures come from two groups.

The first group is common to the whole API. Any method in the Claude API can return the general HTTP errors, and the results endpoint is no exception.

The second group is a short list of codes named for this endpoint. All three share HTTP status 400:

| Error code | HTTP status |
|---|---|
| `claude_code_key_creator_not_member` | 400 |
| `cmek_key_disabled` | 400 |
| `organization_on_hold` | 400 |

Because the status is identical, the number 400 does not tell a client which of the three occurred. The distinguishing value is in the response body, at `error.details.error_code`: inside `error` there is `details`, and inside `details` the field `error_code` carries the code. A client that sees a 400 and finds `organization_on_hold` at that path has received one listed error, and a client that finds `claude_code_key_creator_not_member` there has received another.

These codes should be kept apart from the outcomes reported inside the file. Each line has a `result` whose `type` is `succeeded`, `errored`, `canceled` or `expired`, and an `errored` result describes the failure of that one request in the batch, identified by its `custom_id`.